**Does the agent find out when its memory edit gets discarded?**

*Running Claude Managed Agents (beta) in self-hosted sandboxes with a shared `read_write` memory store. If a sync conflict throws away the agent's work, can I catch a failed tool call?*

There is no failure to catch. The tool call succeeded, and the loss comes afterward, when the worker (your process that syncs files with the store) resolves the conflict at its next sync. Nothing tells the agent.

This happens when a memory changed in the store since the previous sync and the agent also changed or deleted its local file. The store's version replaces the edit or restores the file. A warning in the worker's log is the sole sign of the loss, so that log is the place to watch.